One secret named `CLAUDE_KEY` sits in the vault of a real estate listings company. The developer who created it plans to use it for two jobs: a feed of individual events from the Claude organization, which already works, and a new widget showing total usage and spend.

The plan needs a second credential. The event feed is the Compliance API, which returns per-event records. Usage and cost totals come from the analytics APIs, namely the Claude Enterprise Analytics API and the Claude Code Analytics API. These families answer different questions, they use different keys, and each is provisioned separately. Having set up the Compliance API does not mean the analytics side is set up.

She should provision the analytics API she needs as its own step, then store the two keys under distinct names so each job loads the right one.